`messages.parse()` in the Claude API's Python and TypeScript SDKs validates a structured-output response against its schema. It raises an error when the JSON is cut short, and its `parsed_output` is null when `content` is empty. Both can occur when Claude Opus 5.6 or Claude Sonnet 5.6 stops with `"schema_enforcement_failed"`. The method reads the first `text` block, so requests that combine structured outputs with server tools should call `messages.create()` instead.